A student or faculty member who already has a Free, Pro, or Team Claude account on a university email can keep using it after the university enforces single sign-on (SSO), provided the person is added to the university's SSO application. Being added is what preserves access to the older account once SSO is enforced in Claude for Education. People who are not added fall under separate rules.